**How do I register a reseller customer as a user profile with the Anthropic Python SDK?**

*A company is going to buy Claude API access through our gateway. What call creates their profile, and where does the ID come back?*

Call `client.user_profiles.create`. A user profile is the record that lets Anthropic tell one end customer's traffic apart from the rest of yours. Since this company buys API access from you, set `access_type` to `passthrough`:

```python
client = anthropic.Anthropic()

profile = client.user_profiles.create(
    access_type="passthrough",
    external_user_details={"reference_id": "cust-8f2a1c", "country": "US"},
)

print(profile.id)
```

The new ID, which starts with `uprof_`, is in `profile.id`. For an end customer who simply uses your product, omit `access_type` and you get an `application` user profile.